**A `422` that keeps the provider's message**

A `422` carrying the provider's original message is one form that a rewritten thinking-block rejection can take when an LLM gateway changes the status code. Claude Desktop on 3P handles it in version 18.19841.1 or later: the session removes the earlier thinking blocks and retries, so only the reply reaches the user. Such rejections come from the provider on models with preserved thinking, which bind each thinking block to the request content before it.